**I'd like to build my own report on top of the Cookbook tool evaluation notebook. What data do I get back for each task?**

In the Claude Cookbook "Tool evaluation" notebook (Python, September 10, 2025), `evaluate_single_task` returns one dictionary per task with nine keys. `prompt` holds the task prompt, `expected` the answer from the evaluation file, and `actual` the response extracted from the agent's output. `score` is 1 for an exact match and 0 otherwise. `total_duration` is the task's elapsed time in seconds. `tool_calls` contains the per-tool metrics, meaning a call count and a list of durations for each tool, while `num_tool_calls` totals the calls across all tools. `summary` and `feedback` hold the agent's account of its steps and its critique of the tools.